**Does Anthropic have anything ready-made for finance work in Claude, or do I build it all myself?**

I'm an analyst and would rather not write every modeling prompt from scratch.

Anthropic publishes a set of open-source financial services plugins that give Claude specialized capabilities in five areas: financial modeling, equity research, investment banking, private equity, and fund administration. The set is made up of one core plugin plus several add-on plugins that build on it. They live in a public GitHub repository, and you bring them into Claude by adding that repository as a plugin marketplace, which is a catalog you pick plugins from. After the marketplace is added, its plugins become available for you to add individually. Have a qualified professional review any AI-generated financial analysis before it informs a decision.